**Q: My understanding is that Vertiso Memory has tools meant for picking work back up in a later session, or even on a different device. Is that correct?**

Yes. Besides its tools for capturing and finding memories, Vertiso Memory, a memory layer for AI agents in the Claude marketplace, has what its listing calls session tools. The listing gives hello, handoff and wrap-up as examples and says they let work continue cleanly across sessions and devices. So the case you describe, stopping in one session and resuming in another or moving to a second device, is what the maker says these session tools are for.